**We're moving from Anthropic's hosted Managed Agents to the self-hosted version. I assumed our code keeps authenticating with a Claude API key. Is that right?**

Your applications use a different credential there. With self-hosted Claude Managed Agents, they send requests to a server that you run, and they authenticate with the server API key. Setup generates that key. It fills the position that a Claude API key has when your code talks to the service as Anthropic hosts it.

Both versions expose the same API, so the SDK and the `ant` CLI work against your server. A Claude API key can still appear in the deployment, but as the inference credential: the one your server uses for its own model calls.